A developer at a travel-booking company runs Claude through Claude Platform on AWS. A friend whose company uses Claude Platform directly told her that they stopped Anthropic staff from reviewing safety findings while keeping storage with Anthropic, and she wants the same arrangement.

Her friend turned off Anthropic Human Review, the review of automated safety monitoring findings by a small team at Anthropic. On Claude Platform, Enterprise Data Controls (in beta) permits that on Anthropic-managed storage.

That route isn't open to her. On Claude Platform on AWS, and equally on Claude Models on Google Cloud (Anthropic managed), the only way to turn Anthropic Human Review off is to use Enterprise Frontier Safeguards (EFS). EFS lets an organization bring its own storage and do its own review. She would turn on EFS for the workspace, and her company's team would then get Safety Cases to review instead of Anthropic's team.